**Q: Zoom Video SDK web chat: broadcast vs. DM, and how do I know who I can DM?**

There are two send methods on the chat client, which you get from `client.getChatClient()` after joining. `sendToAll(text)` delivers a message to all participants, and `send(text, userId)` delivers a private message to one user. To find possible recipients, call `getReceivers()`, which lists the users you can message, each with a `displayName` and a `userId`. The chat guide in the Zoom plugin for Claude shows these calls:

```javascript
await chatClient.sendToAll('Hello everyone!');

const userId = 12345;
await chatClient.send('Hello!', userId);

const receivers = chatClient.getReceivers();
receivers.forEach(user => {
  console.log(user.displayName, user.userId);
});
```